**Q: I'm building the portal front end for the merchant agent in `commerce-agents`. What do the `ui`, `ui_partial`, `change_update` and `progress` events carry?**

The full list of event types for `merchant_agent_runtime` is in `commerce_common/streaming.py`. These four work as follows:

- `ui` carries validated, enriched payloads.
- `ui_partial` carries a component while the call producing it is still streaming.
- `change_update` carries a change's whole record each time that change moves. A successful `stage_*` call also sends the preview card.
- `progress` carries status lines from the analysis delegate while `run_analysis` is running.

All of them come out of `MerchantAgent.stream_turn` for the portal to render.